Disabling, revoking or destroying a customer-managed encryption key, or losing the ability to reach it, affects Compliance API transcript reads for local sessions, which are sessions run on users' machines. Any messages page containing content that the key cannot decrypt fails, and it keeps failing until the key can be used. For an organization with such a key, the local session messages endpoint reports the problem as a 503 `overloaded_error` whose message reads "Captured content is temporarily unavailable. Try again shortly."